Among the causes of `storage_not_approved`, a 400 approval error in a Claude Platform workspace with Enterprise Frontier Safeguards (EFS) on, two concern the request itself. One is that the request is the platform's own. A platform that offers EFS to its customers shouldn't send its own requests through that workspace. The other is that the request carries no approved user profile ID, so the platform checks that one is present. The same causes apply to `human_review_exemption_not_approved` and `access_transparency_not_approved`.